**Clearing thinking from context in TypeScript**

Clearing thinking became possible through Anthropic's TypeScript SDK on 2025-10-28, when release 0.68.0 came out. The capability is part of context management, a set of features that `anthropic-sdk-typescript` had started supporting three releases earlier. That earlier release, 0.65.0, was published on 2025-09-29 and was also the one that brought in Claude Sonnet 4.5.